**The `token_verifier` and `auth` arguments of `MCPServer`**

`MCPServer` in the Model Context Protocol (MCP) Python SDK turns on authorization through two arguments. `token_verifier` takes an instance of a `TokenVerifier` subclass, here `JWTTokenVerifier`, written by the server's author. `auth` takes an `AuthSettings` object. Tools are registered afterward with `@mcp.tool()`. The `validate_token_resource` key requires SDK 2.2; earlier versions ignore it.

```python
ISSUER = "https://auth.example.com"
MCP_SERVER_URL = "http://localhost:3000/mcp"

mcp = MCPServer(
    "Math",
    token_verifier=JWTTokenVerifier(),
    auth=AuthSettings.model_validate(
        {
            "issuer_url": ISSUER,
            "resource_server_url": MCP_SERVER_URL,
            "required_scopes": ["mcp:tools"],
            "validate_token_resource": True,
        }
    ),
)


@mcp.tool()
def add(a: float, b: float) -> float:
    """Add two numbers together."""
    return a + b
```